`defer session.Close()` is the pattern for ending an MCP session that provides tools to the beta tool runner in the Claude API's Go SDK. The session must stay open until the runner is done.

```go
mcpClient := mcpsdk.NewClient(&mcpsdk.Implementation{Name: "my-app", Version: "1.0.0"}, nil)
session, err := mcpClient.Connect(ctx, &mcpsdk.CommandTransport{Command: exec.Command("mcp-server")}, nil)
if err != nil { log.Fatal(err) }
defer session.Close()
```

`mcpsdk` is the alias for `github.com/modelcontextprotocol/go-sdk/mcp`.